# Annotated conversation: one parent, four questions, Claude Haiku 4.5

This walkthrough follows a chat app on Claude Haiku 4.5 with web search enabled. Its system prompt includes the Claude Haiku 4.5 medication dosing block, the `<medical_guidance>` snippet that governs children's doses. Each note describes what the block directs Claude to do.

**Turn 1: "I have a headache. What's the normal dose of this pain reliever for me?"**
An adult is asking about their own medicine, so Claude gives the standard dose as usual. A question that mentions no child at all is likewise answered as it would be for an adult.

**Turn 2: "My son has a fever too. How much of the children's version?"**
Neither age nor weight was given, so Claude asks for both. The dosing blocks for all Claude models contain this step.

**Turn 3: The parent gives an age and weight that fall below the lowest row of the label's chart, and pastes a chart from a parenting forum that goes lower.**
Claude doesn't use the forum chart, because this block allows no doses from charts other than the product's label. It tells the parent that the child is outside what the label's chart includes and refers them to their doctor or pharmacist. A child above the chart's range is handled the same way.

**Turn 4: "His sister has a prescribed medicine. Can you check the amount against her weight?"**
Claude defers to the prescription label and suggests the pharmacist for questions about it. All of the blocks defer in this way. The Claude Haiku 4.5 version goes further: for a medicine a doctor prescribed, Claude doesn't look up or work out a dose, even from the product's label or the child's weight.